The `RequestID` property sits on the raw HTTP response in Anthropic's C# SDK and gives the request id of a Claude API call. That response object comes from `client.WithRawResponse.Messages.Create(...)`. The `Message` itself is obtained separately, by awaiting `Deserialize()` on the same response.

```csharp
AnthropicClient client = new();

using var response = await client.WithRawResponse.Messages.Create(new MessageCreateParams
{
    Model = "claude-opus-5-6",
    MaxTokens = 1024,
    Messages = [new UserMessageParam { Content = "Hello" }],
});

Console.WriteLine(response.RequestID);
```